Sesh Nalla, VP of Engineering, spoke in a Code with Claude session in San Francisco on how Datadog built a universal machine tool for Claude Code. In the session, which was recorded, Nalla shared how Datadog built Temper. The session's description calls Temper a constrained framework that produces secure, reusable tools that compound across sessions and teams.